A graduate student studying online speech has cloned Anthropic's example repository onto her laptop and wants to reproduce the accuracy check for its policy enforcement project before a lab meeting. She needs to know what to install, where to stand in the directory tree and what credentials are required.

The project is the content moderation cookbook in the anthropics/claude-cookbooks GitHub repository. Its evaluation needs two Python packages, `anthropic` and `python-dotenv`, and an `ANTHROPIC_API_KEY`. The script is started from the `capabilities/content_moderation/` folder:

```bash
pip install anthropic python-dotenv
# from capabilities/content_moderation/ (needs ANTHROPIC_API_KEY):
python evaluation/run_eval.py
```

The path `evaluation/run_eval.py` is relative to that folder, so she changes into it before running the second command. The script then runs the full moderation pipeline on the labeled samples in all three domains and compares each decision to its expected label.